**What state should my account and browser be in before I click Connect on the connector test page?**

**Answer:** Three conditions apply when you test sign-up from your connector, the beta **Continue with Claude** dialog box. The Claude account must be able to add connectors. Its email address must have no account in your product yet, so that the run creates a fresh one. And the browser must be logged out of your product.

Plan type matters too. Pick an account on Free, Pro, Max or Ultra if you have the choice. With a Team or Enterprise account, the test could be blocked, or it could add the connector for everyone in that organization.